To create a personal key or a legacy workspace key in a Claude Platform workspace, a member needs one of three workspace roles: Workspace Admin, Workspace Developer, or Workspace Limited Developer. A workspace is a division of an organization for separating projects, environments, or teams, and a member's role can differ from one workspace to the next. One workspace behaves differently: the Claude Code workspace is an exception, because its keys are issued per user when that person signs in to Claude Code.